**Everlaw in the Claude marketplace: a reference entry**

Everlaw has a listing in the Claude marketplace, the part of claude.com that presents plugins and partner integrations. The page sits at https://claude.com/marketplace/plugins/everlaw and sums up the integration in one line: "Search and explore your Everlaw database in Claude." An "Add to Claude" link on the page opens in a new tab.

The listing describes the connection as a pairing of two things. Everlaw's AI and analytics, which the listing calls "powerful," are on one side, and the user's Claude-based workflows are on the other. Once Everlaw is connected to Claude, the listing says, a user can search, analyze and pull case insights directly from their documents, and can do so "in seconds." That speed figure is the listing's own claim.

Under the heading "Tools," the listing names three items:

- `GetProjectSearchResult`
- `PostProjectSearch`
- `GetProjectBinders`

All three names contain the word "Project." Two begin with "Get" and one begins with "Post." Two of them, `PostProjectSearch` and `GetProjectSearchResult`, include the word "Search," which matches the listing's headline purpose of searching an Everlaw database from Claude. The remaining name, `GetProjectBinders`, refers to binders. The listing gives these tools by name only, without parameters or descriptions of what each one returns.